**Two update payloads, read line by line (Python SDK)**

Suppose a Claude Managed Agents (beta) agent has a chosen effort level, runs in fast mode, and pins inference to `"us"`. It has been retrieved into the variable `agent` and is moving to Claude Opus 5.6.

**Payload A: the ID alone**

```python
client.beta.agents.update(
    agent.id,
    version=agent.version,
    model={"id": "claude-opus-5-6"},
)
```

An update to a new model swaps out the whole `model` value, so the three missing keys each reset:

- No `effort`: a default level applies, provided that the new model takes one. It might differ from the default that the same model uses in the Messages API.
- No `speed`: the agent drops from fast mode to `"standard"`.
- No `inference_geo`: the pin disappears. The exception is an agent that lists other agents sharing that pin, where the request fails with a 400 error.

**Payload B: the settings restated**

```python
updated_agent = client.beta.agents.update(
    agent.id,
    version=agent.version,
    model={
        "id": "claude-opus-5-6",
        "effort": "medium",
        "inference_geo": "us",
    },
)
print(updated_agent.model)
```

- `"inference_geo": "us"` carries the pin over, and also avoids the 400 error in the multi-agent case.
- `"effort": "medium"` stands for a fresh choice. Begin from the new model's recommended level, not from the old agent's value.
- `speed` is still absent, so this payload also ends fast mode. Add `"speed": "fast"` to keep it, at premium prices, when the target model supports it.

Any setting that the target model doesn't support makes the API return a 400 error, and the agent keeps its existing configuration.